Only the metadata of an Agent Skill, known as Level 1, is always loaded into Claude's context. The Skill's two remaining types of content wait on the filesystem and arrive in later stages, each at a different time and only as needed. As a result, a package of instructions and resources does not use up context at the outset. The name for this staged approach is progressive disclosure.